**Q: Our models run on Bedrock, so I figure the Claude add-in for Outlook won't need any Microsoft Graph consent for the mailbox. Can I skip that step?**

No. The Claude add-in for Outlook reads the user's mailbox and calendar through Microsoft Graph, and Graph access requires a one-time, tenant-wide admin consent no matter which cloud serves the model. Bedrock, Vertex, Foundry or a gateway all make no difference here. Run the consent command from the claude-for-msft-365-install plugin, `/claude-for-msft-365-install:consent`, before you deploy the Outlook manifest. If the add-in goes out without that consent, each user is met with "Need admin approval" the first time they open it.